A product manager is scoping a Windows events app and asks her engineers how much of Zoom's meeting functionality they can reach from code. She wants a number that she can put in a planning document.

The architecture guide in the Zoom plugin for Claude, kept in Anthropic's knowledge-work-plugins repository, describes the Zoom Windows Meeting SDK as having 35+ feature controllers. A controller is the object that operates one feature, such as audio, polling or breakout rooms, and it is accessed through `IMeetingService`, the meeting service.

```cpp
IMeetingPollingController* pollingCtrl = meetingService->GetMeetingPollingController();
```

The guide heads its list of getters "35 controllers as of SDK v6.7.2". That list names 34 getters, and its last entry reads "And more in future versions...". Her document should therefore tie the count to SDK v6.7.2 and treat it as a figure that is expected to grow.